Outputs in Claude Code on the web was improved in version 2.1.336. A "Show earlier files" button looks for older files in long cloud and Remote Control sessions, and published artifacts appear above files. The same release improved editing a scheduled task's GitHub trigger: its repository menu lists the task's own repositories first, replacing a second menu that could appear below it.